**I'm new to this and a bit puzzled. If Ralph Loop just gives Claude the exact same prompt every round, how does it ever get anywhere?**

The prompt stays fixed, but the project changes between rounds. The `/ralph-loop` command of the Ralph Loop plugin for Claude Code tells Claude to work on the task and explains what happens next: "When you try to exit, the Ralph loop will feed the SAME PROMPT back to you for the next iteration."

On each new iteration, Claude can see its previous work in files and in git history. According to the command's instructions, that record is what allows Claude "to iterate and improve." Each pass therefore starts with unchanged instructions and with whatever the earlier passes left behind.